`/plugin-dev:create-plugin`, the plugin creation command in Anthropic's plugin-dev plugin, gives Claude instructions that hold across all phases. Claude tracks progress with TodoWrite and loads skills with the Skill tool when working on specific component types. It uses the specialized agents agent-creator, plugin-validator and skill-reviewer, asks for user confirmation at key decision points, and follows plugin-dev's own patterns as reference examples.